Everything a ski-resort trail-report bot runs on lives in a single European AWS region. Its developer, about to create the encryption key that Claude will use, worries that Anthropic might accept only one particular location.

There is room to choose. For customer-managed encryption keys (CMEK) with AWS KMS, the key can be created in any AWS commercial region, so keeping it beside the bot's other resources is allowed. If speed is the priority, `us-east-2` gives the lowest latency.

The region is picked at creation. In the AWS KMS console, the developer switches to it before clicking **Create key** and selects a Single-Region key. With the AWS CLI, it goes in the `--region` flag, here with the key policy saved as `key-policy.json`:

```bash
aws kms create-key \
  --region us-east-2 \
  --description "Anthropic CMEK" \
  --key-usage ENCRYPT_DECRYPT \
  --policy file://key-policy.json
```